A record of what Claude asked Ivo, and what came back, is kept inside the user's Ivo workspace. With the Ivo plugin from the Claude marketplace, every query is stored along with Ivo Assistant's reply in the form of a chat thread. The value that identifies such a saved thread is called chatId.